Typing fast is normal for users of a sports trivia assistant, and the app forwards each new message immediately. Some of those messages land right after a response in which Claude requested something from an external service but no answer appears.

On the Claude Messages API, check each `server_tool_use` or `mcp_tool_use` block in the response. If no later block in that response has its `id` as `tool_use_id`, the call has no result yet, and the API runs it when the next request arrives. During that time the `user` message can contain only `tool_result` blocks. The same restriction holds while a run of Claude's code from programmatic tool calling is unfinished. The app should queue the fan's text and send it once a response leaves no server tool call, MCP connector call, or code run unfinished.